An executive assistant sees a list of upcoming meetings in her email tool, yet to accept an invite she has to type a request into the chat and describe which meeting she means. She would like a button next to each entry. Her tool is built on the email agent demo in anthropics/claude-agent-sdk-demos.

The demo's UI State and Components Specification makes components interactive: these React views of UI state (persistent application data) can trigger actions with parameters. Each component receives `onAction`, typed as `(actionId: string, params: Record<string, unknown>) => void`. In this TypeScript example, the action ID and parameter name are the developer's own:

```typescript
function AcceptButton({ state, onAction }: ComponentProps<{ nextId: string }>) {
  return (
    <button onClick={() => onAction("accept_meeting", { eventId: state.nextId })}>
      Accept
    </button>
  );
}
```

The parameters tell the action which meeting she picked, so she no longer has to describe it.